# Does a git filter catch chained and nested shell commands?

Tomás, a DevOps engineer, keeps a log of Claude Code's git activity. He worries that a line like `npm test && git push` will slip past, since it doesn't begin with `git`, and he has started drafting his own command parser.

A Claude Code hook handler with `"if": "Bash(git *)"` covers these shapes. The `if` field filters by tool name and arguments, and for Bash it examines each subcommand, including those placed inside `$()` or backticks. With the pattern `Bash(git *)`:

- `git push` runs the hook because the command name matches.
- `npm test && git push` runs it because the `git push` part matches.
- `echo $(git log)` runs it because the nested `git log` matches.
- `echo $(date)` does not run it, since no subcommand fits `git *`.

When Bash input can't be split into subcommands, the hook runs with the pattern unapplied.